**Q: A colleague tells me the Anthropic and Box webinar on enterprise agents featured Sonnet 3.7, and that Box discussed changing its product plans. Has she got that right?**

She has, on both counts. The webinar, "AI agents in the Enterprise: Leadership lessons and demos from Box and Anthropic," offered attendees a look at the latest innovations with Sonnet 3.7 in action. It also covered how Box was reimagining its roadmap so that the focus would be on enterprise AI agents. Box was represented among the featured speakers by its CTO, Ben Kus, who appeared with Anthropic's Michael Gerstenhaber and Barry Zhang.